**Design note: who sees the Claude sign-in button, and when**

*Context.* Our product is adding sign-up from our connector, part of signing in with Claude (beta) on Claude Platform. People who add the connector in Claude will get a dialog box offering **Continue with Claude**. Our login page also needs a Claude sign-in button, and its visibility must follow the state of the OAuth app that our live server uses.

*Phase 1: Who can link reads Test users only.* The button fails for anyone outside the **Test users** list, so showing it to all visitors would expose a broken control. Before deploying, we add the tester's email address to that list, show the button only when a tester cookie is present, and verify that the login page recognizes the tester's browser.

That recognition matters because the connector test passes through the login page. Of its three paths, two use the dialog box directly: new sign-up (**Connect**, then **Continue with Claude**), which should show the same pages as our test server, and return sign-in (**Test again**, then **Continue with Claude**). The third (**Test again**, then **Use a different login**) lands on our login page, where the tester clicks the button. Both sign-in paths should reach the account created at sign-up.

*Phase 2: opening the app.* An app in **Testing** gets published for review, and one limited to our organization gets opened to other people. We continue once it is **Active** and **Who can link** reads **Any Claude user**.

*Phase 3: before the connector review.* We drop the cookie check and show the button to everyone. People who sign up through the dialog box rely on it to sign in again.